# Design note: locating an isolated agent's work in the Python Agent SDK

**Context.** A tool built on the Python Agent SDK shows users where delegated work ended up. Delegation happens through Claude Code's built-in `Agent` tool. Its input always describes the job with `description` (three to five words) and `prompt` (the task itself), and it may add `subagent_type`, `name`, `run_in_background` and `isolation`. The `isolation` field chooses the isolation mode for the agent's changes and accepts `"worktree"` or `"remote"`.

**Worktrees.** On an output with `status: "completed"`, two keys are conditional. `worktreePath` appears when Claude Code kept the subagent's worktree, and it says where to find it. `worktreeBranch` appears when Claude Code created that worktree with git. The display must therefore cope with a path that has no branch, and with neither key being there.

**Cloud sessions.** When Claude Code dispatches the task to a cloud session, the status is `"remote_launched"`. The output holds `taskId` for the dispatched task, `sessionUrl` linking to the session, `description`, `prompt`, and `outputFile`, the path where the agent's output is written.

**Decision.** Branch on `status`, and read the conditional keys with `.get()`:

```python
def where_is_the_work(result: dict) -> str | None:
    if result["status"] == "remote_launched":
        return result["sessionUrl"]
    if result["status"] == "completed":
        path = result.get("worktreePath")
        branch = result.get("worktreeBranch")
        if path and branch:
            return f"{path} on {branch}"
        return path
    return None
```

A completed run with no kept worktree returns `None`, and so does the third status, `"async_launched"`, which marks a background task.